A loop written to wait for `has_more` to become `false` finds no such field on one endpoint family of Anthropic's Compliance API. There, a `null` in `next_page` marks the final page, and any other value is passed back as `page` to continue. The family consists of local and remote sessions, sorted newest first, and their session messages, which default to oldest first.